A 200 from the sample Python webhook handler for self-hosted Claude Managed Agents workers (beta) can mean either of two things, and the body tells them apart. When the handler ran the queued work to completion, it ends with `return {"status": "ok"}, 200`. When the event was of some type other than `session.status_run_started`, it exits early with `return {"status": "ignored"}, 200`. The handler chooses between these paths by reading one field on the verified event, `event.data.type`.